The date check in the `quote-build` skill of Anthropic's Claude for Manufacturing plugin is not finite-capacity scheduling. Its scope is a load check with its reasoning shown: the work the job adds, what is already committed on those work centres, and where the job does not fit. It does not produce a re-optimised shop calendar. The plugin's `daily-production-report` skill holds the same boundary for reschedule proposals.